**What survives an edit in the middle of a conversation?**

Edit one message halfway through a conversation with Claude Fable 5.2, a model with preserved thinking, and the thinking blocks sort into three groups. Those above the edit remain valid. Those Claude had already written below it become invalid. Those Claude writes from now on are valid. Prompt caching is a useful comparison, though there the penalty for changed content is only a cache miss. The Claude Platform mechanism that turns an edit into invalid thinking is the prefix check.